**Can Claude Sonnet 5 advise Claude Sonnet 5.5?**

*My thought: upgrade the main model to 5.5 but leave the older Sonnet, or maybe Opus 4.8, configured as the advisor for now. Fine?*

Neither choice works. With Claude Sonnet 5.5 (`claude-sonnet-5-5`), launched on September 28, 2026, the advisor tool rejected three models in the advisor role: Claude Opus 4.8, Claude Opus 4.7, and Claude Sonnet 5. Both of your candidates are on that list, and stepping back to Claude Opus 4.7 doesn't help. This was one of five ways that code written for Claude Sonnet 5 could break on Claude Sonnet 5.5. Plan the advisor change in the same release as the main model change, choosing an advisor outside those three.